The privacy dashboard lets users of Claude's consumer products, such as Claude Free, Pro and Max, disable the use of location data to enhance product features like web search. That setting covers only the optional use. Anthropic's mandatory inference of country/region-level location for platform security and anti-abuse continues regardless, because it cannot be toggled off.